Five databases can be added to an app through one Claude marketplace plugin: PostgreSQL, MySQL, MariaDB, MongoDB, or Redis. That plugin is Control Plane, and its listing presents the database options alongside two other things a user can do for an app, which are assigning it a custom domain and letting it autoscale.